A parking-garage operator has a gate service in Go and a back-office tool in C#. Both need to add and look up the attendant agent's saved notes, and one developer maintains both. The C# method names, pasted into the Go code, don't exist there.

The SDKs name these Claude Managed Agents memory store (beta) calls differently:

| Task | Go | C# |
|---|---|---|
| Add a memory | `client.Beta.MemoryStores.Memories.New()` | `client.Beta.MemoryStores.Memories.Create()` |
| Fetch a memory | `client.Beta.MemoryStores.Memories.Get()` | `client.Beta.MemoryStores.Memories.Retrieve()` |
| Change a memory | `client.Beta.MemoryStores.Memories.Update()` | `client.Beta.MemoryStores.Memories.Update()` |

Only the update method has the same name in both languages. Go and C# also agree on capitalized field names, `Path` and `Content`. Behavior doesn't vary with the spelling: creating never overwrites an existing memory, fetching returns the latest version in full, and updating changes the path, the content, or both by memory ID.